**Our auditor tool holds a checkpoint at tree size 900. What request shows that today's Access Transparency log only grew from there?**

Ask Anthropic's Compliance API for a consistency proof, which proves that the latest log extends an earlier checkpoint (a signed statement committing to every entry so far). The transparency log is in beta. The endpoint is:

`GET /v1/compliance/transparency_log/consistency?from={size}`

In your case `from` is `900`, the tree size of the checkpoint you hold. The parameter is a required integer. It must be at least 1 and no larger than the latest checkpoint's tree size, and a value outside that range returns `400`. The only other parameter is `organization_id`, an optional string.